A technical writer lost the local folder holding an earlier edition of a skill when he replaced his laptop. The edition is still on the Claude platform, and he wants its files back. In the beta Skills API, the operation Download Skill Version Content does this: it downloads a skill version's content as a zip archive.

```
GET /v1/skills/{skill_id}/versions/{version}/content
```

He fills in `{skill_id}` with the skill's identifier and `{version}` with the version he wants. The trailing `/content` segment is what selects the download. Without it, the path `GET /v1/skills/{skill_id}/versions/{version}` is a different operation, Get Skill Version. Because the content arrives as a zip archive, he saves it and unzips it to recover the files.